**Q: Our LLM gateway sees many requests from Claude Code. How can it tell which of them belong to the same thing the user typed?**

Have the gateway read the `x-claude-code-prompt-id` header. Claude Code 2.1.283, released September 25, 2026, added it to the gateway hint headers so that LLM gateways can group the requests that serve one user prompt.

The header is opt-in, so the gateway will not receive it until you enable the hint headers with an environment variable:

```bash
CLAUDE_CODE_GATEWAY_HINT_HEADERS=1 claude
```

If the header is missing from your gateway's traffic, check that `CLAUDE_CODE_GATEWAY_HINT_HEADERS=1` is set where Claude Code runs and that `claude --version` reports 2.1.283 or later.